`response.stop_reason` and `anthropic.APIStatusError` cover two separate paths in Anthropic Python SDK code for the Claude Messages API. The first is read inside the `try` block once `client.messages.create` succeeds, and it says why generation ended. The second is caught when the request fails, and its `status_code` distinguishes cases such as 429 (rate limit exceeded) and 500 (server error).

```python
client = anthropic.Anthropic()

try:
    response = client.messages.create(
        model="claude-opus-5-6",
        max_tokens=1024,
        messages=[{"role": "user", "content": "Hello!"}],
    )
    if response.stop_reason == "max_tokens":
        print("Response was truncated")
except anthropic.APIStatusError as e:
    match e.status_code:
        case 429:
            print("Rate limit exceeded")
        case 500:
            print("Server error")
```